Columns that line up perfectly however long their contents are, consistent cell borders, and cells that are all selected together as a unit when the table is selected: these three signs indicate a real PowerPoint table object. The Pitch Agent relies on them to tell a true table from text arranged with separators. They form the "Visual verification" list in the PowerPoint XML Reference of the pitch-deck skill, in the GitHub repository anthropics/financial-services.